Patlytics is a plugin listed in the Claude marketplace under the description "Prior art, claims, and portfolio search." According to its listing, Patlytics brings concept-level, AI-native patent search into the assistant. The search is semantic, meaning that it works from the concepts in a query, and the listing describes it as "semantic, not keyword-based."